**Q: I assumed it's better to batch many candidate binders into one job per tool than to launch a job for every candidate. Is that what Binder Gauntlet recommends on a cluster?**

That's right. The Binder Gauntlet cluster rules in the anthropics/life-sciences repository call for one job per tool per batch of candidates, and never one per candidate. The reasoning is that loading a model costs more than scoring one more complex.

The same rule limits parallelism: the Claude Code session may run several jobs at once only up to the GPU quota that you state. Long steps go in the background, and while they run the session is to read earlier results and keep the report current.